Having virtualization enabled on a Linux machine is not enough for local commands from Claude: your user account also needs permission to use it. Granting that permission takes one terminal command, followed by logging out and back in:

```
sudo usermod -aG kvm $USER
```

The command puts you in the KVM group, a requirement for running commands locally with Claude Cowork, the paid-plan feature of Claude Desktop, whose Linux version is in beta.